At a small analytics consultancy, developers run helper programs on their own laptops that give Claude extra tools. Devon, who handles the company's configuration, recently set a short list of hosts that Claude's shell commands may contact. He then notices one of those helper programs talking to a server that isn't on his list.

The helper is a local MCP server, and local MCP servers used by Claude Code run outside the file, host, and credential limits of a Bash sandboxing policy. Devon's allowed-host list, delivered through managed settings, governs sandboxed shell commands. It doesn't apply to these servers, so the traffic he saw is no sign that the policy failed to load.

The separate control for local MCP servers is managed MCP. Devon should use managed MCP to govern the servers and keep the Bash sandboxing policy for Claude's shell commands.